**Testing `autoModeRules` on one device**

To confirm that `autoModeRules` reaches the Auto mode safety classifier in Claude Desktop on 3P:

1. On one device, add a `hard_deny` rule for a harmless shell command.
2. Quit and reopen Claude Desktop.
3. Start a session in Auto mode.
4. Ask Claude to run that command, and check that the classifier blocks it.

```json
{
  "autoModeRules": {
    "hard_deny": ["$defaults", "Never run the logger command"]
  }
}
```